**Q: I need to send an announcement to everybody in our Claude for Government organization. Do I really have to copy addresses row by row from the user list? I use Outlook, if that matters.**

There is a button for this. Claude for Government release 2026.09.22.1 added **Copy user email addresses** to the Users page. It opens a page where organization owners and tenant admins can copy the email addresses of everyone in an organization who has not been deactivated. The addresses can be separated by commas or, for Outlook, by semicolons, so choose semicolons. Deactivated people are left out of the list. For large organizations, release 2026.09.30.1 improved the page so that a list of more than 450 addresses is shown in parts of up to 450, each with its own Copy button.